Before debugging an AI security server connected to Claude Enterprise Inference hooks, find out whose side failed. Trouble with your endpoint or the connection is categorized `webhook_error`. A fault within Anthropic's systems, where your server usually got no call, is categorized `relay_error`, has the type `DlpWebhookRelayError`, and is ignored by the circuit breaker that halts enforcement. Look soon, because only the newest 10 failures are held, each with its time and error type, and they are wiped one hour after the latest. Request content and your endpoint URL are never included. The list is named **Recent errors**.